Per-user bootstrap is an option in the claude-for-msft-365-install plugin in which an admin hosts an endpoint and points the Claude Office add-in at it for per-user MCP servers, skills or dynamic config. When an admin uses it, the `access_policies` array of allow/deny statements goes into the bootstrap configuration. The array is the same one that would otherwise be handed to the manifest, but bootstrap takes it as a native JSON value rather than a string. This one-statement array, which turns off skill authoring for everyone, would be supplied as JSON in this form:

```json
[ { "effect": "deny", "action": "skills.authoring" } ]
```